Someone researching Claude Fable 5 and a colleague researching Claude Mythos 5 end up reading the same safety document. The two names refer to the same model, though Claude Mythos 5 is available only to organizations verified through Anthropic's verification programs. Anthropic covers both in one publication on safety evaluations and deployment decisions. That shared document is the Claude Fable 5 and Claude Mythos 5 system card, found at https://www.anthropic.com/claude-fable-5-mythos-5-system-card.